**Risk review: a chat product with an "edit message" button on Claude Fable models**

Consider an application on the Claude API that lets users rewrite an old message, then resends the altered conversation with the model's earlier thinking blocks in place. How risky that is depends on the model id.

On Claude Fable 5.1, the edit invalidates the thinking blocks, a rule called "preserved thinking" and one of three breaking changes from Claude Fable 5. The other two are a 400 on forced tool use (`tool_choice` `any` or `tool`) and thinking blocks that no other model reads except Claude Mythos 5.1, Claude Fable 5.2 and Claude Mythos 5.2. The edited request might or might not get a 400, so a passing test proves little, and enforcement scope is set per model. On Bedrock and Vertex, accounts and projects that first used Claude there on or after August 31, 2026 get the 400, while for earlier ones it is uncertain. A beta of opt-in controls is available on the Claude API, Claude Platform on AWS, Bedrock and Vertex, with Foundry unconfirmed.

On Claude Fable 5.2 the uncertainty is gone: the history-editing check is enforced for every account.

Two neighboring designs need review as well. A fallback from Claude Fable 5.2 to an older model loses the reasoning, because no model released earlier reads Claude Fable 5.2's thinking blocks, not even Claude Fable 5.1. The opposite direction works, since Claude Fable 5.2 reads earlier models' blocks on the Claude API and, where offered, Google Cloud Vertex AI. Replaying stored conversations under another account is restricted too: Claude Fable 5.2's blocks work only in the account that produced them or in one linked to it.